`.mcp.json`, the file at a Claude plugin's root that references a remote MCP server by URL, must never contain API keys or other secrets. Every person who installs the plugin receives its files, so anything written there reaches all of them. On claude.ai and in Cowork, users sign in through the server's OAuth flow. This entry holds only a type and a placeholder URL:

```json
{
  "mcpServers": {
    "expenses": {
      "type": "http",
      "url": "https://mcp.example.com/mcp"
    }
  }
}
```